**Worked example: turning four admin requests into Claude Desktop on 3P keys**

An administrator of Claude Desktop on 3P (third-party deployments) receives four requests and must name the managed-configuration keys involved.

**Request 1: "Turn off some built-in tools and decide on tool search."** Both are Capabilities settings. `disabledBuiltinTools` is named "Disabled built-in tools" and `toolSearchEnabled` is named "Enable tool search". The administrator also reviews `builtinToolPolicy` ("Built-in tool policy"), the third tool key.

**Request 2: "Control where MCP servers come from."** MCP is the Model Context Protocol, and its server keys are under Connectors. `managedMcpServers` is "Managed MCP servers", and `isLocalDevMcpEnabled` is "Allow local MCP servers". Plugin servers have a pair of keys, `allowedPluginMcpServers` ("Allowed plugin MCP servers") and `deniedPluginMcpServers` ("Blocked plugin MCP servers"). For servers that come from users' and repositories' Claude Code files, the blocking key is `strictPluginOnlyCustomization`.

**Request 3: "Let people exchange files with our managed servers."** Each direction has its own Connectors key: `mcpFileUploadsEnabled` for uploads to managed MCP servers and `mcpFileDownloadsEnabled` for downloads from them. Adding files with @ is `mcpFileMentionsEnabled`. The nearby `mcpAppWidgetsEnabled` carries the app name "Interactive content".

**Request 4: "Decide what artifacts can reach."** Four Capabilities keys answer this. Claude inside artifacts is `artifactsClaudeEnabled` ("Allow Claude in artifacts"), connectors are `artifactsConnectorsEnabled` ("Allow artifact connectors"), devices are `artifactsDeviceAccessEnabled` ("Allow artifacts to use devices") and videos are `artifactsEmbeddedVideosEnabled` ("Allow embedded videos in artifacts").

**Result:** the four requests touch sixteen keys, seven in Capabilities and nine in Connectors. All sixteen also work with the Admin Console.